**Q: Just cloned the Claude Cookbook repo. What are the setup commands for the MongoDB Atlas + Claude Managed Agents example?**

Run two commands, starting from the repo root:

```
uv sync --all-extras
cp .env.example .env
```

Then open `.env` and add `MONGO_URI`, which is the SRV connection string of your MongoDB Atlas cluster. Add Anthropic auth there too, unless it is already configured on your machine. The Python notebook (Python 3.11+) loads the file with `dotenv.load_dotenv()` and then calls `missing_required_env()`. If anything required is absent, an assertion stops the run and lists the variables you still need to set in your environment or `.env`.